An administrator planning automation around groups, reads of custom roles, or Claude Academy enrollments needs a Claude Enterprise (claude.ai) organization. The same condition holds for the Spend Limits API and the Plugins API, and for three beta offerings: the Claude Code Managed Settings API, the Claude Tag API, and the project tag endpoints. All of these are Enterprise-only. One beta group sits outside that restriction and is open to Claude Console organizations as well as Claude Enterprise ones, namely the IP allowlist endpoints.